# Generative AI and Legal Confidentiality: The Background for Using Claude

Lawyers and legal teams want to use Claude for research, drafting, contract review and litigation preparation. Anthropic's position is that they can do so without endangering privilege or client confidentiality, provided the configuration and practices are right. This is Anthropic's perspective as of June 2026 and is not legal advice. The answer for a given practice depends on its jurisdiction, clients and matters.

**Bar guidance.** When email and cloud storage appeared, regulators worried about client confidences passing through third-party servers. The consensus became that lawyers may use such technologies with reasonable care in selecting and supervising the vendor. Anthropic sees generative AI on the same arc. ABA Formal Op. 512 (2024) and later opinions from Florida, D.C., New York City, Pennsylvania, Texas, Oregon and Alaska, among others, do not prohibit use. They apply the existing duties of competence, confidentiality, supervision and verification.

**Court decisions.** *United States v. Heppner* (S.D.N.Y. Feb. 2026) held that a criminal defendant's own use of a consumer AI account, with no involvement from his lawyers, was not privileged work product. The reasoning rested on the consumer privacy terms and the lack of attorney direction. The court did not address lawyers using enterprise tools, and it left open that enterprise-level AI used at an attorney's direction may be privileged.

Four later decisions went the other way: *Warner v. Gilbarco* (E.D. Mich.), *Morgan v. V2X* (D. Colo.), *Tate Group Automotive v. Legacy Automotive Capital* (Tex. Bus. Ct.) and *Assini v. Hayward* (N.Y. Sup. Ct.). Each held that AI-assisted litigation preparation is protected work product and that giving inputs to an AI tool does not, by itself, waive the protection.

None of these rulings is appellate, and courts elsewhere may disagree. Anthropic encourages anyone making deployment decisions to consult their own counsel.